**`analytics.usage.list` and `analytics.cost.list` (Anthropic Python SDK, beta)**

`client.beta.organization.analytics.usage.list(**params)` requests GET /v1/organizations/analytics/usage and returns `SyncReportPageCursor[BetaAnalyticsUsageItem]`. The matching cost method, `client.beta.organization.analytics.cost.list(**params)`, requests GET /v1/organizations/analytics/cost and returns `SyncReportPageCursor[BetaAnalyticsCostItem]`. These are beta methods of the Anthropic Python SDK, separate from `usage_report.list` and `cost_report.list`, which have their own paths and item types.

```python
usage = client.beta.organization.analytics.usage.list(**params)
cost = client.beta.organization.analytics.cost.list(**params)
```